After a full day on a construction site, project coordinator Amal has ten minutes to learn whether anyone assigned her work or settled an open issue. On Fridays she wants a broader view, arranged by project.

The digest command of Anthropic's Enterprise Search plugin offers a flag for each case:

```
/enterprise-search:digest --daily      # What happened today across all sources
/enterprise-search:digest --weekly     # Weekly rollup grouped by project/topic
```

With `--daily`, Amal sees what happened today across all her connected sources. With `--weekly`, she gets a rollup of the week grouped by project or topic. The digest highlights three things: action items, decisions and mentions of the user. It also groups activity by topic, which lets her skim for the parts that matter in the short time that she has.